During an overnight shift, an on-call engineer named Tomasz sees a socket error in the logs of his team's Zoom meeting listener, yet no reconnect follows it. His team built on the RTMS (Real-Time Media Streams) bot example in the Zoom plugin from Anthropic's knowledge-work-plugins repository, and what he sees matches its design. In the `ResilientRTMSConnection` class, `error` events on the signaling and media WebSockets are only logged. Reconnection is tied to the `close` event, and both sockets get the same disconnection handler, so losing either one leads to a new call to `connect()`.

```javascript
this.signalingWs.on('close', handleDisconnection('SIGNALING'));
this.mediaWs.on('close', handleDisconnection('MEDIA'));

this.signalingWs.on('error', (error) => {
    console.error('[SIGNALING] Error:', error.message);
});

this.mediaWs.on('error', (error) => {
    console.error('[MEDIA] Error:', error.message);
});
```

To confirm that a reconnect was triggered, Tomasz should look for a `Disconnected:` log line tagged `[SIGNALING]` or `[MEDIA]`.